`agent_with_overrides` is a form of the `agent` field on a Claude Managed Agents session request (`POST /v1/sessions`, beta `managed-agents-2026-04-01`). It lets a session override the agent's `model`, `system` or `tools`, the fields normally set at the top level of `POST /v1/agents`. The override applies to that session only. An existing agent is still required, so the agent is created first even when overrides are planned.